Meeting minutes at a language school list the models approved for its essay-feedback portal in prose: Opus 4.6, 4.7 and 4.8, Sonnet 4.6 and Haiku 4.5. The developer must turn those names into strings that the Claude API accepts.

The IDs are `claude-opus-4-6`, `claude-opus-4-7` and `claude-opus-4-8` for Claude Opus 4.6, 4.7 and 4.8, `claude-sonnet-4-6` for Claude Sonnet 4.6, and `claude-haiku-4-5` for Claude Haiku 4.5. In these five IDs the version is written with a hyphen, not a dot, and an incorrect ID causes an API error.

The Models API, which returns live data about a model, shows the display name and limits behind each ID. With a Python SDK `client`:

```python
for model_id in ["claude-opus-4-6", "claude-opus-4-7", "claude-opus-4-8",
                 "claude-sonnet-4-6", "claude-haiku-4-5"]:
    m = client.models.retrieve(model_id)
    print(m.id, m.display_name, m.max_input_tokens, m.max_tokens)
```

Here `max_input_tokens` is the context window and `max_tokens` is the maximum output.